Someone who wants to book a flight, a hotel, or a flight and hotel together from within Claude can use a travel listing in the Claude marketplace built for that purpose. It covers searching, comparing and booking across airlines and hotel suppliers worldwide, and it calls the combined flight + hotel option a dynamic package. That listing is lastminute.com, and its address is claude.com/marketplace/plugins/lastminute-com.